**Getting Claude to answer in a Slack workspace**

A team that wants Claude to reply within its Slack workspace has an admin perform one setup that covers everybody. The result is a single Claude identity shared by the team. The product that provides this is Claude Tag, the current offering for Claude in Slack, available to organizations on Team and Enterprise plans. The earlier app, in which each person linked an individual Claude account to chat with @Claude, is retired.